# Design note: three choices in a minimal webhook channel for Claude Code

This server is a channel, an MCP server that pushes HTTP POST bodies into a Claude Code session (research preview). It is TypeScript on Bun, using `@modelcontextprotocol/sdk`.

```ts
const mcp = new Server(
  { name: 'webhook', version: '0.0.1' },
  {
    capabilities: { experimental: { 'claude/channel': {} } },
    instructions: 'Events from the webhook channel arrive as <channel source="webhook" ...>. They are one-way: read them and act, no reply expected.',
  },
)
```

**An empty object marks the channel.** Claude Code registers its notification listener because `capabilities.experimental['claude/channel']` is present. The field is mandatory and its value never differs from `{}`. Together with the optional `claude/channel/permission` key, it is all that channels add to the constructor; `instructions` and `capabilities.tools` come from standard MCP.

**The instructions brief Claude in advance.** The string is recommended, not required, and reaches Claude as context at connection time. Ours names the events and says that no reply is expected. A fuller one explains the attributes on the `<channel>` tag and, for a channel with replies, names the tool to call and the attribute to return, like `chat_id`.

**The listener refuses non-local requests.** A web page on the same machine can reach the port, so the `fetch` handler starts with a guard:

```ts
const local = /^(localhost|127\.0\.0\.1)(:\d+)?$/i.test(req.headers.get('host') ?? '')
if (!local || req.headers.has('origin')) return new Response('forbidden', { status: 403 })
```

Testers who see `forbidden` from `curl` have tripped this guard. They should address `localhost` on the configured port and send no `Origin` header.